Between 2.4 and 5.4 times the metered cost is what Anthropic's coding runs on 478 SWE-bench Pro problems would have cost with every input token billed at the input price. The top value belongs to Claude Opus 5.5 at `xhigh` effort (one run), followed by 3.8 at `high`, 3.3 at `medium` and 2.4 at `low`. Claude Sonnet 5.5 reached 3.1 at `high` and 2.4 at `medium` with cache reads at $0.10 USD per million tokens, or 2.8 at `high` under the $0.20 USD launch price. The Claude Platform feature behind the difference is prompt caching.